Two teams at a freight insurer share one claims agent, but only the platform team keeps it in a repository. The analytics team wants a weekly job on that agent without owning its definition. With `ant apply` (`ant` CLI 1.30.0 or later), which syncs Claude API resources from files, a relative path points at a resource your own files manage. For a resource they don't manage, write the ID itself, such as `agent_...` or `skill_...`. In the deployment's frontmatter:

```yaml
agent: agent_011CYm1BLqPXpQRk5khsSXrs
```

A value that is neither a path nor such an ID goes to the API exactly as written. When the analytics team later defines an agent of its own, it can include an object like this one under `skills`:

```yaml
skills:
  - {type: anthropic, skill_id: xlsx}
```